**Q: Headers for the beta count_tokens endpoint?**

The beta `POST /v1/messages/count_tokens` endpoint of the Claude API, which counts the tokens in a Message without creating it, accepts four optional headers:

- `anthropic-version`, a string
- `anthropic-beta`, an array of beta names
- `anthropic-user-profile-id`, a string
- `anthropic-workspace-id`, a string

Of the four, only `anthropic-beta` is an array. It carries beta names such as `fast-mode-2026-02-01`, which some models require when the `speed` body parameter is `"fast"`. The version, user profile ID and workspace ID headers each hold a single string value.